Memory stores can be attached to Claude Managed Agents sessions on Claude Platform on AWS only when the session runs on a cloud environment, where attachment works as usual. On a self-hosted environment the platform refuses the combination: a session that includes a memory store is rejected at creation. The limit is particular to the AWS offering. With first-party Claude Managed Agents, a session can attach memory stores whether its environment is cloud or self-hosted.